An `org:admin` token and a Console Admin API key both manage a whole Claude Console organization, yet they differ in lifetime and in identity. The token, meaning one that carries the `org:admin` scope, is short-lived and acts as either a person or a service account. The key is a stored secret, and its owner is the organization itself, not any one person.